**Two colleagues disagree: one says Microsoft Foundry supports nine models for compaction and preserved thinking, the other says four. Who's right?**

Both are, because Foundry has two hosting options with separate lists for this beta Messages API feature, which lets thinking in turns kept after an API-written summary stay valid.

Microsoft Foundry (hosted on Anthropic) matches the Claude API's nine: Claude Fable 5.2 and 5.1, Claude Mythos 5.2 and 5.1, Claude Opus 5.6 and 5.5, Claude Sonnet 5.6 and 5.5, and Claude Haiku 5.5.

Microsoft Foundry (hosted on Azure) covers just Claude Haiku 5.5, Claude Sonnet 5.5, Claude Sonnet 5.6 and Claude Opus 5.5. Find out which hosting your deployment uses, since Claude Opus 5.6 and the Fable and Mythos models appear only on the Anthropic-hosted list.